Request code written for Amazon Bedrock has no workspace header, because neither `bedrock-mantle` nor `bedrock-runtime` uses one. Claude Platform on AWS differs on this point. Before sending inference or resource requests to it, make sure each one includes the required workspace header, whose name is `anthropic-workspace-id`. This holds even for `bedrock-mantle` code whose request bodies already match the Messages API.